Searching for a "payer" parameter has cost an afternoon at a tour-bus commentary company. The developer wants to tag which operators funded their own Claude requests last quarter.

No such parameter exists. The Usage and Cost Analytics API has no field that names who paid and no filter on it. For an app using Linked billing, the Claude Platform OAuth beta feature that bills requests to a customer's Claude organization, the answer is inferred from two fields on the cost endpoint. `amount` is 0 for a customer-paid request, and `list_amount` carries the list price either way.

Fetch one row per operator by grouping on `user_profile_id` alone without `time_bucket_width`, then compare the two values. A row with `amount` at 0 and `list_amount` above 0 usually means the customer paid for all of it. Since that's usual rather than certain, label the tag as likely.